Needing zero data retention (ZDR) does not rule out giving Claude recall across conversations. Claude Platform has a ZDR-eligible feature that lets Claude record what it learns in files and read those files back on demand in later sessions. The eligibility comes with a condition tied to the model, because Covered Models are subject to restrictions. The feature in question is the memory tool, used through `/v1/messages` with the `memory` tool included in the request.